Twice as many of the hardest tasks completed, at nearly half the cost, with fewer turns and tool calls per task than Claude Opus 5: these were the results Zeta Labs saw with Claude Opus 5.5, as reported by Anthropic. The reduction in turns is not guaranteed everywhere, and Anthropic warned that some tasks will not show it.